**Stored upload or message text: two routes for an attachment on claude.ai**

An attachment on claude.ai can travel as an uploaded file or as text inside the message. For a Claude Enterprise organization that uses Inference hooks, the route determines which check applies. File checks, in beta, send an upload's details to the organization's AI security server. Prompt checks are controlled by **Check prompts and tool calls**.

| | Uploaded file | File sent as text |
|---|---|---|
| Typical case | A file attached in a chat or project | A plain text or code file that the app reads itself |
| Which check can see it | File check | Only a prompt check |
| Timing | Details go to the server on attach, not on send | Text goes with the message |
| Storage | After `deny`, Anthropic doesn't store the file or pass that upload to Claude | Can be stored before the server answers |

The upload route covers chats, including the unified Claude experience, and projects, on Claude Desktop and the mobile apps too. The new version of projects isn't checked, or isn't always checked. An `allow` verdict lets the file proceed as usual.

The text route is the usual one for plain text and code files in the unified Claude experience. Pasted text and voice text follow it as well. Of a long text, a prompt check might see only part, or nothing.

Both routes can apply to one file. If the app sends the text and also uploads a copy, a `deny` of the copy might not stop the text.

Two actions follow: leave **Check prompts and tool calls** on, and tell members that attaching a file is what sends its details to the server.